Suppose several plugins sync from your claude.ai account into Claude Code terminal sessions and you want to drop just one. Setting `syncClaudeAiPlugins` to `false` would be too broad, because it stops all synced plugins from downloading and loading. Target the single plugin by the name it loads under, `<name>@synced`, and set it to `false` inside `enabledPlugins`:

```json
"<name>@synced": false
```

The method is meant for plugins that your organization doesn't require.